Daniel leads a small legal team whose reviews follow a house template, and he reads bullet lists much faster than paragraphs. He wants briefs that match how his team works.

In Claude Cowork, he can ask Claude to tailor the Legal plugin's `/brief` skill once the plugin is added and his sources are connected. He fills the blank in this prompt:

```
Customize the /brief skill from the Legal plugin for my team. Our reviews and past decisions live in [where our reviews are stored] — set up the daily memo and the topic brief around how my reviews are structured and the format I read fastest.
```

Claude walks him through his document store and templates, then rewrites the skill to match. The result appears as a file card. Daniel selects **Save plugin** to add it to his account.